`compact-2026-09-04` is the beta header for keep-tail compaction on the Claude API, the pattern that summarizes older turns and resends recent ones word for word. It belongs on two requests: the one that asks for the summary, and the one that follows with the compaction block and the kept turns. In the Python SDK it is passed through `betas`:

```python
summary = client.beta.messages.create(
    model="claude-opus-5-6",
    max_tokens=16000,
    betas=["compact-2026-09-04"],
    messages=older,
    compaction={"type": "summarize"},
)
```